Claude Sonnet 5 carries a slightly larger default toolset overhead than the other models that support computer use and browser use. Declaring `computer_toolset_20260801` with its default members adds about 4,590 input tokens on Claude Sonnet 5 and about 4,520 on the other supported models. For `browser_toolset_20260801`, the figures are about 6,670 on Claude Sonnet 5 and about 6,610 elsewhere. All four numbers include the member tool definitions and the tool use system prompt.